Who stores the session data determines how Zero Data Retention (ZDR) applies to Claude Managed Agents (beta). Ordinarily sessions keep their history, sandbox state and outputs server-side, so the product is not currently ZDR eligible. When the customer hosts the entire Managed Agents service and holds that data, the setup is called self-hosted Claude Managed Agents, and under Legacy ZDR it is the exception to the ineligibility.